Nothing in a wedding-planning assistant's prompts ever changes: each Claude model in its route has one fixed `system` prompt and one fixed tool list. The developer assumes that fixed text is safe, yet replayed thinking breaks at some handoffs and passes at others.

Fixed per model is still different across models. The Claude API's prefix check tests whether the conversation before a `thinking` block is unchanged. A break occurs whenever one model that runs this check reads blocks from another model that also runs it, because those blocks were made under the other prompt or tool set.

Two cases pass. One is when the other model's blocks carry no conversation record, which was observed with Claude Opus 5. The other is when the current model cannot read the blocks, since unreadable blocks are never prefix-checked. For pairs that do check, send identical `system` and `tools`.